**The top-level `system` parameter**

`system` is a top-level parameter of the Claude Messages API request body for `POST /v1/messages`. It is available for including a system prompt in the request. Top-level means that it sits directly in the request body, alongside parameters such as `messages` and `max_tokens`, rather than nested inside one of them.